# Camera, Microphone and Share: How Each Custom Input Is Attached in the Zoom Meeting SDK for Windows

The Zoom plugin's "Send Raw Data" guide (in anthropics/knowledge-work-plugins) covers three ways of feeding custom media into a Zoom meeting. Each starts with a class that implements an SDK interface, but they are connected through different objects and calls.

| | Virtual camera | Virtual microphone | Virtual share |
|---|---|---|---|
| Interface | `IZoomSDKVideoSource` | `IZoomSDKVirtualAudioMicEvent` | `IZoomSDKShareSource` |
| Obtained from | `GetRawdataVideoSourceHelper()` | `GetAudioRawdataHelper()` | `meetingService->GetMeetingShareController()` |
| Returned type | `IZoomSDKVideoSourceHelper*` | `IZoomSDKAudioRawDataHelper*` | `IMeetingShareController*` |
| Attaching call | `setExternalVideoSource(videoSource)` | `setExternalAudioSource(virtualMic)` | `StartShareWithPreviewEnabled(shareSource)` |

The camera and microphone are alike in timing. In the guide's video bot, the video object is created and registered after `CreateMeetingService(&meetingService)` and ahead of `meetingService->Join(joinParam)`. The microphone example also registers first and joins second, so that the custom audio serves as the meeting "microphone".

The share differs because it goes through the meeting service's share controller rather than a raw data helper function. Code fetches the controller, constructs its `IZoomSDKShareSource` implementation, and passes that object to `shareCtrl->StartShareWithPreviewEnabled(shareSource)`.

Its callbacks are also named differently. The interface comes from the header `<rawdata/rawdata_share_source_helper_interface.h>`, and the guide's example implements two methods. `onShareSendStarted(IZoomSDKShareSender* pSender)` both keeps the sender pointer and starts a detached thread that sends frames. `onShareSendStopped()` resets the pointer to `nullptr`, and the sending loop finishes as a result.